# Questions and Answers: Setup and Integrations for Anthropic's Marketing Plugin

**Where does the plugin run?**
Its primary target is Cowork, Anthropic's agentic desktop application, and it works in Claude Code as well. It serves content creation, campaign planning, brand voice management, competitive analysis and performance reporting.

**What are the installation commands?**
There are two, run in this order:

```bash
claude plugin marketplace add anthropics/knowledge-work-plugins
claude plugin install marketing@knowledge-work-plugins
```

**How many outside tools does it work with?**
Ten, through integrations called MCP servers: Slack, Canva, Figma, HubSpot, Amplitude, Notion, Ahrefs, Similarweb, Klaviyo and Supermetrics.

**Which ones deal with design?**
Canva creates and edits design assets. Figma provides access to design files and brand assets.

**Which ones handle documents and sharing?**
Briefs, style guides and campaign documents are accessed through Notion. Drafts, reports and briefs are shared with a team through Slack.

**What about email and automation?**
Klaviyo is used to draft and review email marketing sequences and campaigns. HubSpot pulls campaign data, manages contacts and tracks marketing automation.

**Which servers supply analytics and research?**
Amplitude brings in product analytics and user behavior data for performance reporting, and Supermetrics brings in marketing data from multiple platforms for analytics and reporting. Ahrefs covers SEO keyword research, backlink analysis and site audits. Similarweb covers competitive traffic analysis and market benchmarking.

**How can a user tell which tools are connected?**
The plugin's CONNECTORS.md file is the place to check, and it is also the reference for unfamiliar placeholders.